A small press is prototyping a tool that drafts chapter-by-chapter reading guides for book clubs. The developer lifts a Python snippet from the Claude Opus 5.6 migration guide, confirms that it runs, and is about to ship it with only the prompt changed.

One number deserves a second look first. The guide's code examples set low output limits, such as this one:

```python
response = client.messages.create(
    model="claude-opus-5-6",
    max_tokens=4096,
    messages=[{"role": "user", "content": "..."}],
    output_config={"effort": "medium"},
)
```

`max_tokens` is the output limit on a Messages API request, and `4096` was set for a sample rather than for this product. Anyone who copies one of these examples into a project should revisit the limit. Here that means weighing the length of a full reading guide and remembering that thinking is always on for Claude Opus 5.6.